Rosa, a freelance wedding photographer, travels to a different city most months. She is tired of buying a bargain fare and then finding that the trip cost more than expected once she reached the venue. She wants something that compares the full cost first and then handles the purchase.

LetsFG, a plugin listed in the Claude marketplace under the line "Book the best flights or hotels", is built for that. It compares flight and hotel options and real trip costs before the user pays, and then books the flight or the hotel on the user's behalf. Its stated premise is that the cheapest ticket is not always the cheapest trip, and that the same hotel room is not the same price everywhere. Rosa would add it to Claude from its marketplace page.